**Q: How does the IRC think the humanitarian sector should talk about AI results?**

Kristy Crabtree, Global Lead of Technology for Programs at the International Rescue Committee (IRC), told Anthropic the story should center on outcomes. Instead of "AI did this thing," she said, the framing is "health outcomes changed in this way, and AI was a part of that." Her example was the IRC's Burkina Faso pilot, which used Claude to build offline health-data dashboards. According to Crabtree, the visualizations made for better health outcomes there. She said prevention of and response to sexually transmitted infections (STIs) worked, and the IRC knows it worked because it had better visualizations.